**Surely one baseline build is enough to compare prompt edits against, provided I score it carefully?**

Careful scoring does not rescue that design when the prompt stochastically builds the artifact your eval reads. Consider one hill-climb in which every edit was compared against a single baseline build. Rescore noise on the train mean (the average over the cases used while iterating) was near ±1.4. Yet three builds from an identical prompt spanned ~7 points. With that much movement from rebuilding alone, the loop could not tell any of the edits from the default. For a Claude-powered app whose prompt generates a memory store, retrieval index or synthesized corpus, rebuild the baseline two or three times with the prompt unchanged before the first round, and check the spread.